An inventory-forecasting app installs `anthropic[bedrock]` in one deployment and `anthropic[vertex]` in another, and its data classes still sit on Pydantic v1. Before upgrading the `anthropic` Python SDK from 0.x to 1.x, the maintainer budgets a week for renaming install options and rewriting those classes.

Neither job is needed. The bracketed names, called extras, are optional dependency groups, and `anthropic[bedrock]`, `anthropic[vertex]` and `anthropic[aiohttp]` keep the same names in 1.x. Only the version part of each requirement changes:

```text
anthropic[bedrock]>=1,<2
anthropic[vertex]>=1,<2
```

Pydantic is equally undisturbed, because 1.x continues to support both v1 and v2. The forecasting app can keep its v1 classes through the upgrade. The maintainer's attention is better spent on the Python version, since 1.x needs 3.10 or newer.